Between 2 and 5 real risks is the aim for a Privacy Impact Assessment, as opposed to 15 padded ones. Generic entries bulk out the document and teach its readers to skim, so each risk should be specific and connected to the feature's design. That guidance comes from the risk quality standards in pia-generation, a skill in the privacy-legal plugin that Anthropic publishes in its claude-for-legal GitHub repository.